The `x-should-retry: false` response header appears on a Compliance API 500 when the failure is deterministic, meaning each retry fails in the same way. The Anthropic SDK honors the header automatically. A generic HTTP retry library that retries on every 5xx needs to be configured to suppress retries whenever `x-should-retry` is `false`.